**Manual field sales compared with Badger AI, as Badger Maps presents it**

In its Claude marketplace listing for Badger Maps (Standard), Badger Maps contrasts what it calls "the old way of field sales" with Badger AI, the AI layer of its field sales platform. The old way, in its account, involves routes planned by hand, hours of admin after a long day in the field, and follow-ups that fall through the cracks. The company's claim is that Badger AI eliminates all three. Two of the features it describes can be set directly against two of those problems.

| Task | The old way | With Badger AI, according to Badger Maps |
|---|---|---|
| Deciding whom to see and when | The rep plans routes by hand. | The AI Route Planner analyzes the rep's accounts and automatically builds the entire week around meetings already in the calendar. |
| Following up with customers | Follow-ups get missed. | Automated Follow-Up Emails reads the meeting notes, then drafts and sends personalized emails to every customer. |

Follow-ups appear on both rows in practice, because follow-up status is one of the three factors the AI Route Planner uses to prioritize stops. The other two are last visit date and opportunity size.

The tool list for Badger Maps (Standard) in Claude also addresses follow-ups, with two tools: `list_overdue_followups` and `list_future_followups`. Two further tools concern users rather than customers, namely `find_user` and `get_user_profile`.